The Meeting SDK Web 5-Minute Preflight Runbook is the file `RUNBOOK.md` in the partner-built Zoom plugin for Claude, kept in the anthropics/knowledge-work-plugins GitHub repository at `partner-built/zoom-plugin/skills/meeting-sdk/web/RUNBOOK.md`. Its opening instruction is "Use this before deep debugging", and its subject is a Zoom Meeting SDK integration on the Web. The runbook describes itself as a recommended operational convention and not a required skill file. The entrypoint of the skill is `SKILL.md`.